**Q: An older MCP `schema.json` types minimum, maximum and default as integers, but the TypeScript definition says `number`. Which one is right? I spent a morning wondering whether decimals were allowed.**

The TypeScript definition is right, so those fields are not limited to integers. Revision 2026-07-28 of the Model Context Protocol (MCP) specification corrected `schema.json` so that minimum, maximum and default are typed as `number`, in line with the TypeScript. The mismatch was a side effect of how the schema file had been produced: the generator had been run with this option.

```
--defaultNumberType integer
```

Use the `schema.json` from revision 2026-07-28 to get the corrected types.